**Q: Everyone around me is doing something with AI and I have no idea where to begin with Claude Code. What should my first project be?**

The advice from Adam Ward, an Anthropic field marketer who built a weekly sales digest with Claude Code, is to choose the repetitive task that eats the most of your hands-on time and ask Claude to rebuild it. His reasoning is about judgment: because you already do the task manually, you know what good looks like, so you can evaluate what Claude produces. Ward acknowledges that the noise about what other people are doing with AI can make starting hard, which is why he recommends beginning small with familiar work.